**Picking where a Zoom App stores its tokens**

How a Zoom App is built decides where its OAuth tokens go. A simple app on a single server can keep them in a session cookie, whereas production servers running multiple instances are paired with Redis. Serverless apps on Firebase use Firestore, and complex apps with user accounts call for an encrypted database. These pairings appear as "Token Storage Patterns" in the Zoom plugin's Zoom Apps SDK OAuth reference, found in Anthropic's knowledge-work-plugins GitHub repository.